Discernment is one of the competencies in the AI Fluency framework, which Claude Academy teaches in its AI Fluency Framework Foundations course. The term names your ability to evaluate an AI thoughtfully on three fronts: what it produces, how it produces it, and how it behaves. A person practicing Discernment checks the result itself, examines the way the AI reached that result, and considers its conduct during the exchange.